**Worried about surprises: if my agent's `skills` list points at a GitHub directory on someone's branch, will each `ant apply` pull whatever they pushed last?**

No. For a skill reference of the form `https://github.com/<owner>/<repo>/tree/<branch>/<dir>`, `ant apply` downloads that directory, uploads it to the Claude API, and pins it to the resolved commit. The commit is recorded in your lockfile, `claude-lock.json`, and later runs stay on it.

New upstream commits arrive only when you ask for them with `--upgrade`, which re-resolves skills referenced by GitHub URL:

```bash
ant apply --upgrade
```

Commit the lockfile afterward so that other runs use the same pin. If the repository is private, set `GITHUB_TOKEN` so the download can succeed.